The custom data retention setting an organization uses for chats, projects, and artifacts doesn't cover Claude Tag transcripts or Claude Tag memory. It does cover artifacts that a Claude Tag session published to claude.ai, which follow the same retention rules as the organization's other shared artifacts. Separately, if the organization has another retention period that covers cloud sessions, that period can also delete Claude Tag sessions.